**Q: While making an inventory of our Anthropic credentials, I found a Console Admin API key and an Analytics API key. Does that pair cover every kind of organization data, or is there another category?**

There is another one. Audit and compliance data is served by the Compliance API, and that data uses its own key types. Treat it as a separate setup, described at https://platform.claude.com/docs/en/manage-claude/compliance-api-access.

The two keys in your inventory are the ones used by Anthropic's product analytics APIs. The Console Admin API key (`sk-ant-admin01-...`) calls the Claude Code Analytics API for daily Claude Code productivity metrics. The Analytics API key, an Enterprise Admin API key with the `read:analytics` scope, calls the Claude Enterprise Analytics API and also works with the Usage and Cost Analytics API.